# Glossary: terms you meet when verifying a Claude Enterprise MCP tunnel

These entries cover the final verification after a tunnel stack is set up to reach Anthropic through an HTTP forward proxy.

**Tunnel client.** This is the part of the tunnel stack that holds the connection to Anthropic. Its log is where verification starts.

**Connect token.** This is the credential that Anthropic accepts when the tunnel client authenticates. It is distinct from the setup token, which should be revoked as soon as setup passes.

**`relay authenticated`.** A log line with this text tells you that Anthropic accepted the connect token. In a passing result, these lines also name your routes, so read them for the route names as well as for their presence.

**`at capacity`.** This text must be absent from the log. One such line means that the output doesn't match a passing result, and the rule is the same for Helm and Docker Compose installs.

**Log search.** This is the first stage of verification, and it looks for both phrases at once. On Docker Compose, run it from the deployment directory:

```bash
docker compose logs tunnel-client | grep -E "relay authenticated|at capacity"
```

The result you want is `relay authenticated` lines carrying your route names, with nothing that reads `at capacity`. When the output differs, find the matching case under Check the connection.

**Tool call test.** This is the second stage. Once the log search is done, you test the tunnel with a tool call, and verification is complete only after both stages.

**`doctor` check.** This separate command shows how the tunnel client connects to Anthropic. It answers whether the client uses the forward proxy, which the log search can't show, because a directly connected client passes that search too.